**Worked example: counting visual tokens for two large monitors**

A team runs the computer use toolset (`computer_toolset_20260801`) with Claude Opus 5.5 on the Claude API and has two monitors available. Every model that supports this toolset, like all models from Claude Opus 4.7 onward, accepts images up to 2,576 pixels on the long edge and 4,784 visual tokens in total. Visual tokens are computed as `⌈width / 28⌉ × ⌈height / 28⌉`, and this count, rather than the approximate 3.75-megapixel equivalent, is the measure to size against.

| Display | Long edge | Visual tokens | Within limits? |
| --- | --- | --- | --- |
| 2560x1440 | 2,560 | 92 × 52 = 4,784 | Yes, exactly at the cap |
| 2560x1600 | 2,560 | 92 × 58 = 5,336 | No |

The 2560x1600 monitor passes the long-edge test and still fails on tokens. Its screenshots must be resized in the application before they are returned. Claude expresses coordinates in the pixel space of the full-display screenshot it was given, so the team keeps the scale factor and converts each coordinate back to screen space before clicking. Since the toolset takes no display dimensions, those two steps in application code are the whole job.

Fitting the cap does not make 2560x1440 a good choice. Resolutions above 1920x1080 are best avoided because of performance issues, and using one requires accurate coordinate scaling. In addition, a request holding more than 20 images faces a stricter limit on each image's width and height. Screenshots of 1920x1080 or smaller fit that limit; any that exceed it should be resized before they are first sent.

The team's agent works in web applications, for which 1280x800 or 1366x768 is recommended, so it picks 1366x768. General desktop tasks would call for 1024x768 or 1280x720.